**A cache that freezes each day too early**

To save requests, a podcast network's developer fetches each day of Claude Enterprise activity once, as soon as it appears, and stores it for good. A later spot check finds that some stored counts of Cowork connector calls are smaller than what a new request returns for the same date.

The network's Cowork sessions run in the cloud, in Anthropic-managed environments instead of on users' machines. For those sessions, `connectors_used_count` in Claude Enterprise Analytics API user activity can be low for the most recent available day until the next day's data arrives. The field sits in `cowork_metrics` and in `chat_cowork_unified_metrics.sessions`.

The cache should treat the newest day as provisional, request it again once the following day is available, and overwrite the stored value. Dates before November 9, 2026, stay low regardless, because they omit most cloud-session calls and are not restated.